A freelance developer has the merchant tool server running locally and has opened a tunnel so that the hosted agent can reach it, yet the requests come back with HTTP 421. The cause is a safeguard in the merchant-mcp-server from Anthropic's anthropics/commerce-agents repository: its DNS-rebinding check answers 421 when the `Host` header has not been rewritten to the loopback address. During development, the server should be reached through an HTTPS tunnel that does two things. It terminates on loopback, and it rewrites the `Host` header to `127.0.0.1:<port>`. With the server at its usual address of `127.0.0.1:8201/mcp`, the rewritten header reads `127.0.0.1:8201`. Her fix is in the tunnel's header handling.